Going from 100 clients to more than 200 per financial advisor, with service levels kept up, is the long-term effect projected for one wealth management platform built on Claude. The projection rests on an expected saving of over five hours a week for the average advisor. These numbers are what Nevis, the company behind the platform, expects to happen, and the doubling of client capacity is described as something that should come over time.